An IT administrator at an engineering firm with a Claude Enterprise organization is building an internal inventory of how staff have customized Claude. So far she has emailed colleagues and asked them to paste their saved personal instructions into a spreadsheet.

The Compliance API returns that text directly. Its user preferences endpoint, in beta for Claude Enterprise organizations since October 15, 2026, gives the text that each organization member saved in two places: **Instructions for Claude** in claude.ai and **Global instructions** in Cowork.

```
GET /v1/compliance/organizations/{org_uuid}/user_preferences
```

She calls it with the organization's existing Compliance Access Key and the `read:compliance_user_data` scope. One condition applies since January 5, 2027: instructions are withheld for some members who were part of a domain claim or started moving personal account data into an organization, and those members appear to have none.